# Tools in the Claude API

Most work depends on systems that Claude cannot check by itself, such as project management software, databases and files. The Claude API gives Claude access to that external data, and to actions in those systems, through tools. A tool is a function that the developer defines and exposes to Claude. The developer explains what the function does and which inputs it accepts, and Claude decides when a call is needed.

## Who runs the function

With a tool you define, execution stays on your side. Claude asks for the call and your code performs it. The exchange has three steps:

1. Claude requests a tool call.
2. Your code executes the function.
3. The result is sent back to Claude, which continues its work.

These steps can repeat until Claude has the information it needs.

## What a definition contains

A tool is declared as a JSON schema with three parts: `name`, `description` and `input_schema`. Definitions travel in the request body, inside an array called `tools`. This one exposes a building code lookup to a compliance review agent:

```json
{
  "name": "lookup_building_code",
  "description": "Look up a specific building code section by its identifier. Returns the full text of that code section.",
  "input_schema": {
    "type": "object",
    "properties": {
      "section": {
        "type": "string",
        "description": "The building code section to look up"
      }
    },
    "required": ["section"]
  }
}
```

The `name` identifies the tool, and the `description` states both what it does and what comes back. The `input_schema` declares an object with one string property, `section`, and lists that property under `required`. Nothing in the JSON implements the lookup itself, because the function that fetches the code text lives in your application.